A revenue team that wants Claude to work from current subscription, invoice, customer and payment records can make that connection through a plugin in the Claude marketplace. The data it exposes is live and comes from the user's own Chargebee records. The plugin is called Chargebee, and its one-line description reads "Live billing intelligence for your revenue team".